A music teacher named Helen keeps lesson ideas, shopping lists and her stretching plan in Apple Notes. She has heard that Claude can work with those notes, and she wants to know which piece makes that possible and where it runs.

The piece is Claude's Notes connector, listed under the name "Read and Write Apple Notes". It is a desktop extension, meaning that it runs inside the Claude desktop app on a Mac. As the name says, it works in both directions: Claude reads from the Apple Notes app on that computer and writes to it. Helen therefore needs the Claude desktop app installed on her Mac, and once it is installed she enables the extension under Desktop extensions. From then on, Claude can read what she keeps in Apple Notes on that Mac and save a new exercise routine there.